**Q: Same subagent name defined in several places in Claude Code. Which wins?**

Claude Code uses the definition from the highest-priority location. From highest to lowest, the order is:

1. Managed settings, which apply organization-wide.
2. The `--agents` CLI flag, which applies to the current session.
3. `.claude/agents/`, which applies to the current project.
4. `~/.claude/agents/`, which applies to all your projects.
5. A plugin's `agents/` directory, which applies wherever the plugin is enabled.

For example, if both your project's `.claude/agents/` and your personal `~/.claude/agents/` define `code-reviewer`, the project version (priority 3) is used over the personal one (priority 4). A definition passed with `--agents` at launch outranks both, and a managed definition outranks that.